`pause_after_compaction` must be `true` for a Claude message thread, an append-only conversation, to accept the `compact_20260112` edit that enables threshold compaction (beta). The edit also cannot contain `instructions`, while `trigger` may be set or left out. Any other form returns a 400 error. The accepted form is available on the Claude API, Claude Platform on AWS, and Claude in Microsoft Foundry.

```json
"context_management": {
  "edits": [{ "type": "compact_20260112", "pause_after_compaction": true }]
}
```